Helen teaches high school chemistry and is moving from another AI service to Claude. She'd like a saved copy of what the old assistant learned about her lesson planning, and she wants to decide what comes across.

Claude's memory import starts with an export prompt that Anthropic recommends sending to the current service, asking it to list every stored memory. That prompt isn't fixed: Helen can customize it to exclude any sensitive information before importing the results into Claude. For the saved copy, if her current service supports generating files, she can also ask it to export her memory as a Markdown file and keep that for her records.

She then pastes the exported text into Claude's import flow, available on the web and Claude Desktop, and clicks "Add to memory." Imports are experimental, so Claude may not incorporate every entry.